Progressive disclosure is the three-level loading system that skills use to manage context efficiently, according to the skill-creator skill in Anthropic's financial-services repository. The first level is metadata, meaning the skill's name and description, about 100 words that are always in context. The second is the body of SKILL.md, the skill's instruction file, which loads when the skill triggers and stays under 5k words. The third is bundled resources, loaded as needed by Claude. That last level is described as unlimited because scripts can be executed without being read into the context window.